**`passthrough` user profile ID mismatches**

A `passthrough` user profile ID on a continue request is compared with the one on the create request of a message thread (Claude API beta). Adding it, changing it or leaving it out returns a 404 with the code `thread_not_found`, so send one identical ID on all requests or send it on none. When the mismatch was accidental, fix the ID and retry the continue request. Replaying the full conversation instead can lose earlier thinking blocks.